When a user wants HTTP/SDK code that makes direct API calls, or when a job is MCP-only (MCP being the Model Context Protocol), one Claude marketplace plugin is explicitly ruled out by its own listing. The wording is: "Use only for CLI workflows; do not use for MCP-only work or as a substitute for direct API calls when the user wants HTTP/SDK code." This restriction belongs to Preset CLI Skills, whose skills cover command-line workflows driven by `sup`.